**Decision guide: choosing an audit type for `/seo-audit`**

`/seo-audit` is the search engine optimization (SEO) skill of the Marketing plugin in Anthropic's anthropics/knowledge-work-plugins repository. It spans keyword research, on-page analysis, content gaps, technical checks and competitor comparison, and it delivers a prioritized action plan of quick wins and strategic investments that a marketer can act on immediately. The choice among its five audit types depends on the question being asked.

| The question | Audit type |
|---|---|
| How healthy is the site's SEO overall? | Full site audit |
| Which keywords are worth pursuing for a topic or domain? | Keyword research |
| Which topics do competitors rank for that this site does not? | Content gap analysis |
| Are there problems with crawlability, speed, structured data or infrastructure? | Technical SEO check |
| How does the site stand head-to-head against specific competitors? | Competitor SEO comparison |

A user who specifies no type gets a full site audit.

Content gap analysis suits a team that is deciding what to write next. It looks for competitor topics and keywords that the site does not cover, and for formats that competitors use and the site lacks, namely guides, comparison pages, glossaries, tools and templates. It also looks for funnel gaps, meaning content missing at the awareness, consideration or decision stage of the buyer journey, and for topic clusters, where a pillar page could be built with supporting content around it.

Naming competitors is optional. When the user names none and the chosen audit type requires competitor data, the skill tells Claude to use web search to identify 2-3 likely competitors based on the user's domain and keyword space.